A film-subtitling product shows a row for the main agent and one for each helper it calls in. After an editor archives the whole job, the main row still reads "active".

The product subscribes only to `session.thread_terminated`. In Claude Managed Agents webhooks (beta), that event fires for child threads alone, when such a thread was archived or exhausted its retries. The primary thread, where the session's own agent works, never reports its end that way.

The end of the primary thread, including archiving the whole session, surfaces only as `session.status_terminated`. Adding that event to the endpoint's subscriptions closes the main row. Because `session.status_terminated` also fires for an unrecoverable error, it should not be displayed as a success by default. The delivery holds just `type` and `id`, so fetch the session with a `GET` call for its current details.